Managed Agents memory stores have beta status on four platforms: the Claude API, Amazon Bedrock, Claude Platform on AWS, and Claude Models on Google Cloud (Anthropic managed). The feature, which lets an agent keep information across sessions, isn't eligible for zero data retention (ZDR). Sessions are stateful resources, and their transcripts persist until you delete them. One exception exists, namely self-hosted Managed Agents under Legacy ZDR.